A file download from a Claude connector fails when the fetched bytes differ from what the tool's result stated, so estimates won't work. Under the experimental MCP files extension, the exact length belongs in the target's `size` field and the true file type in `mimeType`. A checksum is included when your server has one. It must be a SHA-256 over the entire file, encoded as base64url without padding, and it goes in the `value` of the `digest` object next to `"algorithm": "sha-256"`.